**Q: What margins show up on the income statement generated by the financial-statements skill in Anthropic's finance plugin?**

The template shows three margin percentages, each placed directly beneath the profit line it belongs to:

- gross margin, under gross profit
- operating margin, under operating income (loss)
- net margin, under net income (loss)

In the financial-statements skill from Anthropic's knowledge-work-plugins repository, each margin row is filled in for two columns only, the current period and the prior period. The gross margin row of the template looks like this:

```
  Gross Margin                XX.X%      XX.X%
```

The template's variance and budget columns are left empty on all three margin rows.